**`http://127.0.0.1/callback` with `redirectPort` unset**

`http://127.0.0.1/callback` is the redirect URI to register for Claude Desktop on 3P's Workforce Identity sign-in to Google Cloud's Agent Platform (formerly Vertex AI) when the identity provider (IdP) permits loopback redirect URIs on any port. That behavior is the RFC 8252 native-app pattern, which Microsoft Entra ID supports under the **Mobile and desktop applications** platform. With such an IdP, the administrator leaves the `redirectPort` field of `inferenceVertexWorkforceOidc` unset, and the operating system chooses the port on each sign-in.